Step 6 of `rfq-to-quote`, the skill in Anthropic's Claude for Manufacturing plugin that takes a request for quote (RFQ) through to a finished quote, is the data-gathering step. It pulls cost history, comparables, routings and operation actuals through the `data-consolidate` skill and the plant's ERP, and Claude loads `../data-consolidate/SKILL.md` before running it. The step includes a backflush check: when recorded actuals agree within 1%, every one of them is labelled `probable_standard`. The label is not reserved for the single actual that happens to equal the routing.